An operations lead at an insurance brokerage has a list of twenty manual procedures and is tempted to have AI agents copy each one step for step. The 2026 State of AI Agents Report on claude.com advises against simply digitizing existing manual processes. It recommends prioritizing use cases where agents do one of two things.

The first is amplifying expert judgment, with data analysis as the report's example. The second is eliminating low-value work, with process automation as the example; the report describes that as reducing friction in repetitive workflows that slow teams down but don't require deep expertise. Applied to his list, the recommendation means asking of each procedure whether an agent would strengthen an expert's analysis or remove repetitive work, and putting first the items where the answer is yes.